**Q: If I share my grant-writing project in Claude with my team, do they get my chats too? And does "public" put it on the internet?**

No on both counts. A Claude project is a workspace with its own instructions, files and chats. On Team and Enterprise plans, sharing one gives colleagues its instructions and files, while the chats inside it aren't shared. Each person's chats stay private by default.

"Public" has a narrower meaning than it sounds: a public project is visible to everyone in your organization, and nobody outside it. Whether you have these options at all depends on your Owners, who decide if projects can be shared or made public.